A team lead named Hana wants an automated reviewer that comments on code but never touches it. So far she has relied on a sentence in the prompt, "do not change anything", and she would prefer the reviewer simply lack the ability.

In the Claude Agent SDK, she defines the reviewer as a subagent, a separate agent instance that the main agent delegates to, and sets its `tools` field to three read-only tools:

```python
tools=["Read", "Grep", "Glob"]
```

The list leaves out Edit, Write, and Bash, so the subagent can examine code but cannot modify files or run commands. The same list suits an architecture analyzer, and it is written `tools: ["Read", "Grep", "Glob"]` in TypeScript.

One exception applies: with `memory` enabled, a subagent also gets Read, Write, and Edit, so it is no longer read-only.